An MCP maintainer whose extension proposal is still in draft, or not yet submitted, does not have to wait to start a repository for it. SEP-2133, the Model Context Protocol proposal on extensions created 2025-01-21 and preserved as a Final record, says any maintainer MAY open one at that stage. It goes in the official modelcontextprotocol GitHub org under the `experimental-ext-` prefix, as `experimental-ext-interceptors` does, and it is called an experimental extension repository.